**Can't find `reference_id` among the IDs Anthropic sends me. Who supplies it in Inference hooks, and must I keep it?**

Your side supplies it. In Inference hooks, which only Claude Enterprise organizations can use, `reference_id` is returned by your AI security server, the service that answers Anthropic's signed requests with allow or deny. The delivery identifier Anthropic sends you is a different thing: the `webhook-id` header, equal to the body's `request_id`.

A production server should save `reference_id` next to every verdict it returns. Anthropic logs each denial as an `inference_hooks_request_denied` activity that carries the `reference_id` your server returned, and joining those Activity Feed entries to your own records depends on having that value stored. Discard it, and the activity's `reference_id` has nothing to match in your system.